Version 2.0.0 of the Anthropic CLI (`ant`), released 2026-10-21, added support for the new API version `2026-10-21` and marked that addition as a breaking change. Two additions to list spend limits, the operation that lists spend limits, shipped in the same release: a `workspace_id` filter and the `usage_tier` scope type.